# Questions about buttons that won't press in a Claude Code mod

These questions concern buttons that a Claude Code mod draws in the band, the rows above the prompt where each mod gets its own row.

**My test's `press` call reports `key each once`, yet I never set a key. Where does the duplicate come from?**

From the labels. A button without a `key` prop uses its label as its key, so two buttons both labeled "Run" share the key `Run`. The message means the drawing holds more than one button with the key you passed to `press`. Set a separate `key` on every button.

**My button's hotkey worked until I installed another mod. Which button gets the key now?**

In the terminal, neither one. When another mod's row in the band claims the same hotkey, the key presses no button at all. To verify this, turn off the other mods that draw rows, one by one, until your key responds. You can then pick a different `hotkey` for your button or ask the other author to change theirs.

**The band turned into a dim row reading `▸ plugin panel hidden`. Did my mod break?**

No, the band is collapsed. Pressing Ctrl+X then Ctrl+A does that, as do any keys you bound in their place, and in fullscreen rendering so does clicking `[-]` on the first row.

**Can an `action` binding still reach my button while the band is collapsed?**

It can't, and neither can a hotkey.

**How do I get the band back?**

Press the keys named in the dim row, which are Ctrl+X then Ctrl+A by default. In fullscreen rendering you can click the row. Otherwise the band remains collapsed until Claude Code is started again.